`key:=value` positionals and `--tool-arg key=value` pairs in `mcpdo tools/call` take their types from the tool's input schema. `mcpdo` is the experimental Model Context Protocol (MCP) client in `@modelcontextprotocol/inspector`. A property declared `"type": "string"` receives the text as typed, so `zip:=10001` sends `"10001"`. A `number`, `integer`, `boolean`, `object` or `array` property is JSON-parsed. If the value doesn't parse to the declared type, the result is a usage error that names the key.